**How to sequence a retail AI transformation, following Anthropic's three steps**

Anthropic sets out a structured approach to adopting AI in "The enterprise AI transformation guide for retail." It developed the approach while working alongside retail leaders like Shopify, L'Oréal and Lotte Homeshopping. The steps run in this order.

1. **Lay your foundation.** Begin with stakeholder alignment and governance.
2. **Launch strategic pilots.** A pilot is a limited trial of a use case, and these pilots are designed for quick, impactful wins.
3. **Scale what works.** Expand the successful efforts while building organizational capability.

Before starting, it helps to know the four difficulties that, by the guide's account, leave the route unclear for many retail leaders:

- Systems for e-commerce, point of sale, inventory management, CRM (customer relationship management) and marketing automation form a fragmented technology stack.
- Return on investment (ROI) is hard to predict because demand swings with the seasons.
- In customer service, automation pulls against the "human touch."
- People who understand retail operations and AI capabilities alike are hard to find.

The guide says it covers the essential elements for success at each step. On pilots, it aims to show readers how to structure them so that they demonstrate value quickly while also building organizational capability. On the people side, it sets out to explain what it calls proven approaches for managing change, for AI upskilling (training staff in AI skills), and for driving adoption across diverse teams.